**Governance without becoming the bottleneck**

Boards ask CISOs to move fast, and governance work such as mandating controls can make security look like the bottleneck. Jason Clinton, Anthropic's Deputy CISO, says this is the observation he hears most from peers, and his CISO guide to agentic AI argues it need not be true. As evidence he points to agents used for security-questionnaire responses and for reading vendor questionnaire responses and subprocessor-change notifications, flagging those Anthropic should object to. The teams running those agents are Anthropic's own Governance, Risk, and Compliance (GRC) teams.